**Segment 1 in the QuickDesign UGC video pipeline**

Segment 1 is the clip that the QuickDesign UGC video pipeline generates first and sequentially, before any other segment. It is a standard Seedance 2.0 R2V (reference-to-video) call with native audio, and `--generate-audio` is on by default. The quickdesign plugin gives this QuickDesign CLI command, where the angle-bracketed values are placeholders:

```bash
quickdesign video generate \
  --provider seedance \
  --reference-image <seg1-ref.png> \
  --aspect-ratio 9:16 --duration <Ns> --resolution 1080p \
  --wait -o <seg1.mp4> \
  -p '<prompt using @Image1 reference syntax>'
```